Tomás heads operations at a furniture maker. His supervisors want an AI assistant, and he has two questions: will it know what is really happening in the procedures they already follow, and will work stay inside those procedures? The plant runs them in Process Street.

The Process Street listing on the Claude marketplace speaks to both. It says the integration provides "real operational context and a controllable, auditable way to work inside your existing processes." The listing ties this to what users can do with it, such as inspecting run history, checking task status and triggering new runs. The stated result is that teams find it easier to get answers and take action directly within Process Street. These are the listing's own claims, and Tomás can weigh them as such before choosing "Add to Claude."